`recording.completed` is a Zoom webhook event whose meaning, according to the webhooks reference of the Zoom plugin, is "Recording ready for download". The Zoom plugin is a partner-built Claude plugin in the GitHub repository anthropics/knowledge-work-plugins. Its reference lists this event separately from `recording.stopped`, which it describes only as "Recording stopped".